A developer maintaining invoice-matching agents for a wholesale distributor drafts a quick recovery script: load the backup straight over the live database of the self-hosted Claude Managed Agents deployment. A colleague asks what happens if the load fails halfway.

The restore procedure avoids that risk by never loading into the current database. It begins by stopping your clients and any workers that you started yourself. The backup then goes into a second database of its own, named after the current one with `_restored` added: `<database>_restored`. A failed load can't harm the current database, because that database isn't the target.

If the load hits an error, the developer fixes the cause and loads into a freshly created `<database>_restored`. Once a load succeeds, the databases are swapped by renaming, so connection settings keep working. This approach needs disk space for two databases.